# Decision guide: Delete, Remove, Cancel or Archive in Anthropic's Go SDK

In anthropic-sdk-go, the method for ending or detaching something depends on the resource.

**You want to delete a telemetry destination.** Call `client.Organization.TelemetryDestinations.Delete(ctx, destinationID)`. Like `Get`, it takes no params struct. It sends DELETE /v1/organizations/telemetry_destinations/{destination_id} and returns `*anthropic.DeletedTelemetryDestination`. When the destination only needs a change, use `Update` with `anthropic.OrganizationTelemetryDestinationUpdateParams`, which sends POST to that path and returns `*anthropic.TelemetryDestination`.

**You want to take one workspace off a telemetry destination.** Call `client.Organization.TelemetryDestinations.Workspaces.Remove(ctx, workspaceID, body)`, where `body` is `anthropic.OrganizationTelemetryDestinationWorkspaceRemoveParams`. Pass the workspace ID as the string, not the destination ID that `Workspaces.List` expects. The request is DELETE /v1/organizations/telemetry_destinations/{destination_id}/workspaces/{workspace_id}, and the result is `*anthropic.DeletedTelemetryDestinationWorkspace`. The opposite operation, `Workspaces.Add`, sends POST to the same path and also takes the workspace ID.

**You want to cancel a beta message batch.** Choose `client.Beta.Messages.Batches.Cancel(ctx, messageBatchID, body)` with `anthropic.BetaMessageBatchCancelParams`. It posts to /v1/messages/batches/{message_batch_id}/cancel and hands back a `*anthropic.BetaMessageBatch`.

**You want to delete a beta message batch.** Choose `client.Beta.Messages.Batches.Delete(ctx, messageBatchID, body)` with `anthropic.BetaMessageBatchDeleteParams`. This distinct method sends DELETE /v1/messages/batches/{message_batch_id} and returns `*anthropic.BetaDeletedMessageBatch`.

**You want to retire an agent.** The beta group `client.Beta.Agents` offers no `Delete`. Its `Archive(ctx, agentID, body)` method takes `anthropic.BetaAgentArchiveParams`, sends POST /v1/agents/{agent_id}/archive, and returns `*anthropic.BetaManagedAgentsAgent`.